Aleph, listed among the plugins in the Claude Marketplace, connects Claude to live finance data and includes these seven deletion tools in its tool list:

```
delete_dimension
delete_dimension_value
delete_mapping
delete_mapping_rules
delete_calculated_item
delete_exchange_rate
delete_check
```

Dimensions and dimension values have separate tools, as do mappings and mapping rules. Calculated items, exchange rates and checks each have one deletion tool in this set.